To work out whether someone on Claude Platform can make a given key, start with the kind of key. For a service account key, an organization-scoped key, or a key for the default workspace, the answer lies in the person's organization role. For a personal key or a legacy workspace key inside a particular workspace, the deciding factor is the workspace role, and three roles qualify: Workspace Admin, Workspace Developer and Workspace Limited Developer. That workspace-role rule has an exception in the Claude Code workspace.